**Which environment variables affect where Claude Code keeps its configuration?**

*I keep a tidy home directory. Does Claude Code honor XDG, or is there some Claude-specific variable for the config location?*

Two June 2025 releases addressed this, one for each variable. Claude Code 1.0.6 (June 2, 2025) made the Claude-specific `CLAUDE_CONFIG_DIR` environment variable respected everywhere. Later that month, version 1.0.28 (June 24, 2025) added `XDG_CONFIG_HOME` support to the configuration directory.

For version checks, consistent handling of `CLAUDE_CONFIG_DIR` dates from 1.0.6, while `XDG_CONFIG_HOME` support dates from 1.0.28. Running `claude --version` shows which release you have installed.